**Q: How many tools for "remind me a week from Thursday" via the Claude API?**

Plan on 3 to 4 custom tools. That is the figure Claude Academy's "Building with the Claude API" course gives for this goal, and its reminder project builds three separate ones, each matched to a limitation the course identifies in Claude:

- **Get the current date time** tells Claude the current date and time precisely, since Claude might know the date but not the exact time.
- **Add duration to date time** gives Claude reliable date arithmetic, since it doesn't always handle time-based addition well.
- **Set a reminder** actually sets the reminder in your system, since Claude has no built-in mechanism for that.

A custom tool here is a capability that you, the developer, build and give to Claude.